**C# service, approval workflow. On approval I need Claude active in that Slack channel. Must I branch on whether the channel was set up before?**

No branch is needed. With the Claude Tag API, you turn Claude on in an approved channel by setting up the channel with `enabled` set to `true`. In the C# SDK the name is `Enabled`, as it is in Go. If the channel is already set up, the same step works and the channel keeps its other settings.

Right after that, attach each Bundle (a named set of access) that the channel needs, so that its first session has its tools. The API is in beta and is available to Claude Enterprise organizations only.